**Just want one hoodie for myself, made through the Fourthwall plugin in Claude. That's allowed, right, and I can see it before I buy?**

Right on both counts, going by Fourthwall's listing in the Claude marketplace. The listing states "No minimums required," so Fourthwall's stated terms do not ask for a bulk quantity. As for seeing it first, you type your ideas into the chat and the Fourthwall plugin returns live previews that show different colors and different design placements. The order comes last: you place it once you are happy with what the previews show.